**Several people in our Claude Enterprise org asked for the same connector. Can I turn them all down through the API in one go?**

Yes. Those asks are gathered into one Connector Request per directory connector, meaning per listing in the connector directory, and the Claude API has a Deny Connector Request endpoint for it:

```
POST /v1/organizations/connector_requests/{directory_connector_id}/deny
```

One call denies the organization's Connector Request for that connector, and every member waiting on it is denied. The only path parameter is the connector's directory ID. The endpoint belongs to the Connectors API, which is in beta and open to Claude Enterprise organizations only, excluding those with HIPAA readiness enabled. Send the header `anthropic-beta: ce-connectors-2026-09-16` and authenticate with an Admin API key that has the `write:connector_requests` scope.